# How to Pick Up Earlier Work in Claude Code

These steps cover returning to a previous Claude Code session or worktree, with the release that introduced each behavior.

**1. Find the session interactively.** Run `/resume` to open the session picker. As of 2.1.108, the picker starts with sessions from the current directory. Press `Ctrl+A` to list sessions from all projects.

**2. Or resume by title from the command line.** Release 2.1.101 taught this form to accept a session title that was set with `/rename` or `--name`:

```bash
claude -p --resume <name>
```

**3. Get context back.** The recap feature, added in 2.1.108, provides context when you return to a session. Configure it in `/config`, or request one manually with `/recap`. In 2.1.108, users with telemetry disabled could force it with `CLAUDE_CODE_ENABLE_AWAY_SUMMARY`. Release 2.1.110 then enabled recap for those users, with an opt-out through `/config` or `CLAUDE_CODE_ENABLE_AWAY_SUMMARY=0`.

**4. Re-enter an existing worktree.** The `EnterWorktree` tool gained a `path` parameter in 2.1.105, which switches into a worktree of the current repository that already exists. Some old worktrees may be gone, because that release also made stale agent worktree cleanup remove worktrees whose PR was squash-merged, where it had previously kept them indefinitely.

**5. Read any error closely.** Since 2.1.108, messages separate server rate limits from plan usage limits, 5xx/529 errors show a link to status.claude.com, and an unknown slash command prompts a suggestion for the closest match. If `settings.json` contains a hook event name that Claude Code does not recognize, versions from 2.1.101 no longer ignore the entire file on that account.